**One install, three calls**

A developer at a veterinary-clinic software company wants Claude to carry out multi-step cleanup jobs on appointment exports, and isn't sure which library to add to the Python backend. Claude Managed Agents is reached through the `anthropic` package:

```bash
pip install anthropic
```

After building a client with `client = anthropic.Anthropic()`, the developer works with three create methods, all under the `client.beta` namespace:

- `client.beta.environments.create` makes an environment, defined by a `name` and a `config` such as a cloud type with networking rules.
- `client.beta.agents.create` makes an agent, the reusable object holding the model, system prompt and tools.
- `client.beta.sessions.create` starts a session from an existing agent and an environment ID.

For any method or field beyond these, the developer should check the Python SDK repository or the relevant docs page instead of extrapolating from cURL examples or another language's SDK.